Amara edits trade reports and wants to approve each time Claude looks something up online. Until now she has typed "check with me before searching" at the start of her chats.

Her company has a third-party (3P) deployment of Claude Desktop, which uses its own model provider. There, v5.11492.0 (2026-11-12) added Web search and Web fetch under Connectors in the + menu and in Customize > Connectors. Each person can set either one to Always ask or Blocked. Amara opens Customize > Connectors and sets Web search to Always ask.

These personal choices can't loosen the organization's `builtinToolPolicy` or `disabledBuiltinTools` settings, so she can't undo a limit that comes from them. If her company's provider were Bedrock, she would find only Web fetch listed.